Kenji builds tools for a newsroom. The editors are happy with the third revision of their fact-checking agent, and he wants the lead agent to start exactly that revision as a helper. Both are Claude Managed Agents agents, managed through the Anthropic Terraform provider.

In the `anthropic_beta_agent` resource, he adds an `agent` entry to `multiagent.multiagent_20261001.subagents.enabled.predefined_agents`, the list of agents that can be spawned as session threads. The entry has two optional fields. `id` is a String holding the agent ID. `version` is a Number naming the specific agent version to use, and it must be at least 1 if specified.

```terraform
multiagent = {
  multiagent_20261001 = {
    subagents = {
      enabled = {
        predefined_agents = [
          { agent = { id = anthropic_beta_agent.checker.id, version = 3 } },
        ]
      }
    }
  }
}
```

A value of 0 would break the minimum.